Elena's developers are about to update their terminal coding tool, and she wants to know whether company logins through the Bedrock proxy need preparation first. Her organization uses identity provider sign-in for Amazon Bedrock in Claude Desktop on 3P, where a proxy validates each user's token.

She must add a second redirect URI, the one for the terminal, when three conditions all hold: the configuration is managed from the Enterprise Admin Console, developers sign in to the organization from Claude Code in the terminal, and the sign-in flow isn't `broker`. The URI has to be added before developers use Claude Code 2.1.336 or later.

If the flow is `broker`, which signs in through the OS identity broker, Claude Code in the terminal can't use the proxy until she allows browser sign-in. The steps for allowing browser sign-in include adding the redirect URI.